An empty entry in `user_profile_ids[]` doesn't refer to any customer. On the Admin API endpoint `GET /v1/organizations/external_storage`, which lists the buckets registered for Enterprise Frontier Safeguards (EFS) under the name External Storage, it matches storage held by the calling organization itself. The filter otherwise takes customers' user profile IDs, such as `uprof_011CZkZCu8hGbp5mYRQgUmz9`, and is limited to 10 IDs.